A regional sales director at a building materials company has a forecast meeting on Monday. She needs to see which deals might slide, fix a few stale dates, and hand leadership a written account in their usual style.

Salesforce in Claude, the plugin Anthropic released in beta, builds an interactive dashboard when a seller asks for a pipeline view. It shows coverage by stage, the deals most likely to slip and why, and drill-down by account. From the dashboard, a seller can tell Claude to move a close date or change a stage, and Claude updates the record in Salesforce. Dashboards can be shared with leadership or the team, and Claude can draft the forecast narrative in the format leadership expects. As a sales leader, she can run the same views across her whole team.